**Q: Where do I find what Claude can hook up to for legal work? Separate lists per tool type?**

Anthropic says they can be browsed together. Under the heading "Connect Claude to your legal ecosystem," its Claude for legal teams page (claude.com/solutions/legal) invites teams to browse plugins in one place. Three categories of tool are named: legal research, document management, and contract tools. A team that uses one product for research, another for storing documents, and a third for contracts can look for plugins for all three in that single place when connecting Claude to its legal ecosystem.